A postdoc in a marine ecology lab comes back from three months of fieldwork, opens her laptop and finds that the separate desktop program she used for her Claude research sessions is no longer the place to work. She wonders whether the product was discontinued and whether she has to start her projects from scratch.

Claude Science still exists, but it has moved. The standalone Claude Science desktop app has closed, and Claude Science is now part of Claude itself, where it is available to turn on. Because she used the standalone app before, she can add her work to Claude by going to claude.ai/move-claude-science. If she has questions about the move, Anthropic also provides a migration FAQ.